Before launching a travel-itinerary agent, a developer wants evidence that the agent server she hosts talks only to the services she expects. She has a week of outbound connection records and no method for reading them.

A self-hosted Claude Managed Agents server connects only to a documented set of destination types, which makes a two-step audit possible. First, she notes which hosts her deployment uses for those destinations: the inference provider that answers model calls, the database, allowed MCP servers and Git hosts, credential and token services, and anything else she configured, such as an OpenTelemetry collector or a secret manager. Second, she looks through her egress proxy or firewall log for any other host.

The destination list covers only the server. Workers, the programs that run the agent's shell and file tools in sandboxes, are separate and have whatever network access their sandbox allows.